`x-claude-code-prompt-id` is a header that Claude Code, Anthropic's agentic coding tool, added to its gateway hint headers in version 2.1.283. It lets an LLM gateway group the requests that serve one user prompt. The header is opt-in, and it is enabled with this environment variable:

```
CLAUDE_CODE_GATEWAY_HINT_HEADERS=1
```